Signing in, adding a key, and viewing keys are separate steps of a customer-managed encryption key (CMEK) setup on Claude Platform on AWS, and the IAM principal you sign in with needs a matching permission for each. Viewing keys takes two actions, `aws-external-anthropic:ListKeys` and `aws-external-anthropic:GetKey`. Adding one takes `aws-external-anthropic:RegisterKey`. The sign-in itself depends on `aws-external-anthropic:AssumeConsole`.